**Finding out what happened to a batched request**

A request in a Claude API Message Batch can end in three broad ways: it is processed and yields a Message, it is processed and fails with an error response, or it is not attempted at all because of something like cancellation or expiration. All three outcomes are reported in the same place on the request's line in the `.jsonl` results file, next to `custom_id`. That place is the `result` field.